**One metadata route is not the whole job**

Priyanka's real-estate listings connector for Claude lives at `/mcp`. She published the JSON file describing her login setup at a single well-known address, then noticed in her logs that clients first ask for a longer URL.

That file is the protected resource metadata, the RFC 9728 document that tells Claude which authorization server protects an MCP endpoint. A server using lazy authentication (sign-in deferred until a protected tool is called) should serve it at both `/.well-known/oauth-protected-resource/<your-mcp-path>` and `/.well-known/oauth-protected-resource`. When the MCP URL has a path such as `/mcp`, clients try the path-suffixed form from RFC 9728 section 3.1 first.

In Express with TypeScript, where `protectedResourceMetadata()` builds the document:

```ts
app.get("/.well-known/oauth-protected-resource", (_req, res) => {
  res.json(protectedResourceMetadata());
});

app.get("/.well-known/oauth-protected-resource/mcp", (_req, res) => {
  res.json(protectedResourceMetadata());
});
```